To see how much activity an entire organization had over a span of dates, a developer using the Claude API can request organization-wide activity summaries for that date range. The request is a GET to a path under `/v1/organizations/analytics`, ending in `summaries`:

```
GET /v1/organizations/analytics/summaries
```

Anthropic's reference for organization analytics names this operation Get Activity Summaries.